On the office network, a theater company's script-adaptation tool works. From one rehearsal venue, the same long jobs hang and end with no reply at all. The tool sends a non-streaming request to the Claude API with a large `max_tokens` value and waits for the whole adapted script.

For a non-streaming request, the API sends the response headers only when the response is complete. Some networks might drop connections that stay idle for a certain period, and the request can then fail or time out without any response from Anthropic. That makes a large `max_tokens` without streaming a combination to avoid.

The streaming Messages API is the suggested choice for longer-running requests. In the Anthropic TypeScript SDK, the developer can call `client.messages.stream()` and then `finalMessage()` to receive the complete message, or pass `stream: true` to read the events directly.